`1d`, a one-day time bucket, is the single granularity that the legacy cost endpoint `/v1/organizations/cost_report` makes available to Claude Console organizations. A time bucket is the fixed interval over which data is aggregated. Days are counted in UTC, and a day's costs are returned only after that day has ended. Even then, the most recent day in the report can be incomplete. The finer `1m` and `1h` buckets exist only on the usage endpoint, `/v1/organizations/usage_report/messages`.